Bug bounty reports, security reviews and verified vulnerabilities can each set off automated security work. The first can launch variant analysis, the second can start a scan with candidate findings attached to the review, and the third can update static analysis tooling to prevent a recurrence. Some teams had linked their harnesses to events in this way, according to "Using LLMs to secure source code," which Anthropic published on May 27, 2026.